So that an AI client can ask for approval before any nCino configuration is altered, the tool that carries out such changes is annotated as destructive. The changes are also restricted in where they can happen: only registered sandbox orgs accept them. Within those limits, an administrator can have Claude change a feature flag or a system property using the nCino MCP, the connector that links Claude to an nCino environment.